The Adaption plugin for Claude includes these tools for creating and transforming datasets: `import_dataset`, `run_dataset_adaptation`, `augment_dataset`, `translate_dataset`, `localize_dataset`, `combine_datasets` and `generate_dataset`. Alongside them is `list_invent_domains`, named for Invent, the plugin's feature that generates synthetic datasets from a natural language description without seed data.